Spacing decides whether a pipe is caught by the example Python command check for the Claude API bash tool. Written as `cat data.txt | grep x`, the `|` becomes a separate token and the command is rejected. Written as `cat data.txt|grep x`, it passes, because the tokenizer leaves `data.txt|grep` whole:

```python
tokens = shlex.split(command)
```

The same separate-word condition applies to `&&`, `||`, `;`, `&`, `>`, `<` and `>>`. Later tokens beginning with a backtick or `$` are also blocked. The eight operators live in the set that Anthropic's validator calls `SHELL_OPERATORS`.